"What exactly was measured?" asks the tech lead of a marathon-results site, when a colleague proposes to stop pasting finisher tables into Claude API prompts. The proposal is to upload the table with the Files API and let Claude query it through code execution.

Anthropic's test used a public CSV of 1,862 rows and 25 aggregate questions: sums, filtered counts, group-bys and a date filter. The reference answers were computed by pandas. Pasted into the prompt, the table weighed about 91,000 input tokens on every request. Uploaded and queried with code execution, the run on Claude Sonnet 5 cost about a twelfth as much, and correct answers rose from 7 to all 25. Claude Opus 5 showed the same pattern.

One condition matters for the lead's estimate: neither approach used prompt caching, so the cost ratio compares two uncached runs.